`destination` is the field of `PermissionUpdate`, the Python Agent SDK dataclass for programmatic permission changes, that says where the update is applied. It takes one of four strings: `"userSettings"`, `"projectSettings"`, `"localSettings"` or `"session"`. Setting it is optional, because its default is `None`. The kind of change is named separately, in the update's `type` field.

```python
destination: (
    Literal["userSettings", "projectSettings", "localSettings", "session"] | None
) = None
```